`Variant.model` and `Variant.suspicious` are two optional hillclimb/v2 `state.json` fields that put markers on a version compared in a hillclimb eval report.

```ts
model?: string | string[],
suspicious?: { note: string },
```

The first holds the distinct `row.model` values as a string or an array of strings, and more than one value brings up a "mixed" chip. The second takes an object with a `note`, and the renderer responds with a WARNING badge that has a tooltip.